A logistics company's operations engineer, Tomás, gets paged every time one of his agents stops working. Most of the pauses turn out to be harmless, yet he has to open each session to learn that, and he wants the alert itself to say why the agent stopped.

In the Managed Agents beta of the Claude API, that reason is already recorded. When an agent pauses, `GET /v1/sessions/{session_id}/events` returns a `session.status_idle` event, and its `stop_reason` object has a `type` with one of five values: `end_turn`, `requires_action`, `retries_exhausted`, `budget_reached`, or `refusal`.

```json
{
  "type": "session.status_idle",
  "stop_reason": { "type": "budget_reached" }
}
```

(Other fields are omitted.) Tomás can branch on `stop_reason.type`: stay silent for `end_turn`, a turn that finished naturally, and put the value in the alert text for the other four.